# Comparing `agent_id` and `actor_sub` as a basis for access rules

An MCP server or gateway that receives agent identity tokens from self-hosted Claude Managed Agents can learn two things from a token's claims: which agent is calling and, in some cases, who started the session. The token is a short-lived JWT signed by the Managed Agents server.

| | `agent_id` | `actor_sub` and `actor_iss` |
|---|---|---|
| Names | The agent, by its ID in the API | The caller that created the session |
| Applies | To the access check on every request | With single sign-on, on the token of a tool call |
| Role in rules | An access rule must allow it | Used when a rule depends on the caller |

**The agent claim is the base.** A correct audience is not enough to grant access, because whoever authors an agent can ask for a token for that audience. The receiver needs a rule allowing the specific `agent_id`, and subagents must be allowed under their own IDs.

**The caller claim says who created the session and no more.** The model chooses each call, so a name in `actor_sub` is no evidence that the caller approved the call.

**The caller claim can be missing.** Examples include:

- the token sent with a tool listing
- the token sent with a subagent's call
- any token in a session that the server API key created

Consider a gateway rule that lets only certain signed-in callers use a ticket-closing tool. A call to that tool from a session created with the server API key can carry no `actor_sub`. The gateway has no caller to evaluate and should refuse the call.